**Is the address wrong, or is the payload too big?**

A Claude API request whose URL has a bad endpoint path or resource ID can point at nothing, and the answer is a 404 `not_found_error`; both parts of the URL deserve a check. A request can also exceed its endpoint's byte maximum. On the first-party Claude API that maximum is 128 MB for the Messages API and 256 MB for the Batch API, for example. Going over it yields a 413 `request_too_large`.